**We just revoked a stolen connect token for our MCP tunnel in Claude Enterprise. Can the thief still see our traffic in the meantime?**

With nothing but the token, they can't read it, though they may still receive it. As long as connections opened with the revoked connect token stay up, whoever holds the token can take requests intended for your MCP servers, and those requests can fail.

The window closes when the open connections end, which happens within about 5 minutes, or within 1 hour during an outage of Anthropic's token check. The holder can't open new connections after the revoke.

The limit on reading describes someone who has only the token. If stored keys, a host, or an Owner's account could be exposed too, check whether you need the compromised MCP tunnel response.